**Tracing each request to a person or workload**

So that requests can be tied to a named user or workload identity, customers in Anthropic's Cyber Verification Program must leave user profiles switched on in the workspace that received the grant (the Granted Workspace). Sharing is ruled out at every access level: two people cannot use one sign-in, seat, or session, and workload identities cannot be shared either. No browser extension or proxy tool may expose a session to someone who is not an Approved User satisfying all the requirements. The program names these rules Usage Attribution and Personal Access.